**Q: I assumed a syntax check in an eval gives partial credit, say 7 out of 10 for code that's almost right. Is that how the validators score?**

The syntax validators in the Claude Academy course "Claude with Google Cloud's Vertex AI" give no partial credit. Each Python validation function strips surrounding whitespace from the model's output with `text.strip()` and then tries to parse it as its format: JSON, Python or regex. If parsing succeeds, the function returns a perfect score of 10. If parsing fails with an error, the syntax is invalid and the function returns 0. The JSON version shows the pattern that all three share:

```python
import json

def validate_json(text):
    try:
        json.loads(text.strip())
        return 10
    except json.JSONDecodeError:
        return 0
```

Code that is nearly right but doesn't parse scores 0.